Marisol runs a two-person studio that built a recipe-scaling tool for Claude. She wants home cooks to find it through Anthropic's listings and assumes one approval will keep it listed for good.

The Anthropic Software Directory Policy sets the terms. It covers "Software": Model Context Protocol (MCP) servers, Skill folders, plugins, apps, and other software, containers, or data. Users discover Software through Anthropic's "Directories," meaning directories, repositories, surfaces, or similar offerings.

Anthropic reviews submissions for safety, security, and compatibility with Anthropic Services and other Software. Review happens at the start and continues afterward, and Anthropic may require developers to address compliance issues to stay included. Marisol's tool must remain compliant, including with any future changes to the requirements, to keep its place. She should plan to revisit the policy and fix whatever Anthropic raises.